`AnthropicOkHttpClient.builder()` starts manual client configuration in the Anthropic Java SDK. Chaining `.apiKey("my-anthropic-api-key")` hands it the Claude API key as a string, and `.build()` returns the `AnthropicClient`. This is the in-code alternative to `AnthropicOkHttpClient.fromEnv()`, which takes its settings from system properties or environment variables instead.

```java
import com.anthropic.client.AnthropicClient;
import com.anthropic.client.okhttp.AnthropicOkHttpClient;

AnthropicClient client = AnthropicOkHttpClient.builder()
    .apiKey("my-anthropic-api-key")
    .build();
```